Month-end at a restaurant chain means long ledger reconciliations, which a bookkeeping assistant runs in the background. One evening Claude's reply is cut short, the Python program exits, and a reconciliation job keeps running unattended.

A loop over async tools (slow tools answered first with a running result, later with a final one) on the Claude Messages API can end early. Stop reasons such as `max_tokens` and `refusal` end it, and those two aren't the full list, so cleanup shouldn't depend on which reason arrived:

```python
try:
    run_loop()
finally:
    end_running_calls()
```

Both functions are the application's own. `end_running_calls` adds unsent final results to `messages`, stops each running job, and records a `tool_result` with `"status": "failed"` for it, without sending a request. For a `max_tokens` stop, raise `max_tokens` and rerun. Async tools need a model that supports them, and the SDK's tool runner doesn't support them.